Consider a job that calls `DELETE /v1/compliance/apps/projects/{project_id}` several times for one project in the new projects experience and records only the final Compliance API response. Marking the project as untouched from that response would be a mistake, because earlier calls might have deleted part of its sessions or even the entire project. The job should check whether the project still exists, and content that must still go is a matter for your Anthropic representative, who needs the `request-id` response header. This caution covers any 503 from that delete whose message ends in "nothing was deleted."